Turning on outbound identity federation comes first when you request Amazon Bedrock zero data retention (ZDR) for end customers through the AWS CLI. With it enabled, AWS can confirm to Anthropic that the account is yours.

```bash
aws iam enable-outbound-web-identity-federation
```

The CLI route has three prerequisites: AWS CLI 2.42.0 or later, a role in the account that can run the commands and holds the `sts:GetWebIdentityToken` and `sts:TagGetWebIdentityToken` permissions, and a session with at least one hour remaining. That last point requires a role that allows sessions longer than an hour.